Cowork usage tags are a Claude Desktop feature that Anthropic's Claude changelog announced as a beta on December 8, 2026. The entry, titled "Cowork usage tags are now in beta on third-party clouds," applies to organizations that run Claude Desktop on a third-party cloud. It is filed under the Claude product, the Desktop surface and the IT and admins department. A usage tag is a label, such as client, that people fill in on a Cowork project so that admins can see usage by that label.